Two developers describe the same coupon code with a `minLength` rule, which Claude structured outputs do not support. One writes a raw JSON schema into `output_config`, and the SDK passes it to the Claude API exactly as written, constraint included. The other uses a Zod schema with the TypeScript SDK, and the constraint is stripped from the outgoing schema and validated on the client. The Python SDK does the same for Pydantic models. That automatic removal and client-side check applies to Pydantic and Zod definitions, not to raw schemas.